# Worked example: a slow tool call inside a workflow

An engineer notices a long `claude_code.tool` span in Claude Code's OpenTelemetry traces (beta) and wants to know who ran it and why it took so long.

**Who ran it?** The span has an `agent_id`, so a subagent or teammate made the call, since main-session calls omit that attribute. It has no `parent_agent_id`, which would name the spawning agent and is absent for the main session and for agents spawned directly from it. A `workflow.run_id` beginning with `wf_` shows that a Workflow tool run spawned the agent. Agents with another origin lack it. `workflow.name` reads `custom`, because user-authored names are replaced unless `OTEL_LOG_TOOL_DETAILS` is set.

**Where did the time go?** The span's `duration_ms` is wall-clock time that includes the permission wait along with execution. The engineer opens `claude_code.tool.blocked_on_user`, whose `duration_ms` measures only the wait. Time in the tool body would show on `claude_code.tool.execution`.

**How did the wait end?** The blocked span shows:

| Attribute | Value |
| - | - |
| `decision` | `cancelled` |
| `source` | `user_abort` |

Unlike `accept` or `reject`, where `source` would name an origin such as `config`, `hook`, or `user_temporary`, this result means that no decision was made and the tool didn't run. A message that needed immediate delivery interrupted the turn during a pending permission prompt or auto mode check.

**What other records relate?** The engineer searches by `tool_use_id`, which is the model's `tool_use` block id, or a Claude Code-generated ID for a call from code in Code Mode. The same value identifies a call on `tool_decision` and `tool_result` events and in hook payloads. `gen_ai.tool.call.id` duplicates it under the OpenTelemetry GenAI semantic convention.